**Effort is purely a billing knob, right? My users complain about waiting, so I hadn't thought of touching it.**

It affects the wait as well. In Anthropic's runs on DeepWideSearch, a 220-question benchmark that mixes many-row data collection with multi-hop web retrieval, Claude Fable 5 took 4.5 minutes per problem at `low` effort. At its default effort level, it took 7.9 minutes per problem, so the lower setting finished 3.4 minutes sooner. Those runs were on August 2, 2026, with 3 runs per configuration. Effort is one of the tradeoff levers on the Claude Platform, exchanging cost for intelligence, and these timings come from one model on one benchmark. Check answer quality on your own tasks before you lower it for speed.